**Onboarding memo: how our PHP service talks to Claude Managed Agents**

Welcome to the team. Here is what goes out to a Managed Agents session and what comes back, using the PHP SDK's beta `sessions->events` methods.

Work is handed to a session as an event. You call `send()` with the session ID and an `events` list holding an entry of type `user.message`. Its `content` is a list of blocks, not a bare string:

```php
$client->beta->sessions->events->send(
    $session->id,
    events: [
        [
            'type' => 'user.message',
            'content' => [['type' => 'text', 'text' => 'Review the auth module']],
        ],
    ],
);
```

You will notice that this call has no `requestOptions`. Elsewhere in our code there is a Guzzle client built with `['stream' => true]`, and new colleagues sometimes pass it everywhere. It is required only for `streamStream()`, the call that opens the session's event stream. Sending a message or a tool confirmation works on the default HTTP client.

The agent's answer shows up on that event stream, which we open before sending, as `agent.message` events. Each event type keeps its useful data in a different property, so check `$event->type` before reading anything:

| Event type | What to read |
|---|---|
| `agent.message` | `$event->content`, a list of blocks |
| `agent.tool_use` | `$event->name`, the tool's name |
| `session.error` | `$event->error?->message` |

Two habits go with that table. Read `$block->text` only after confirming `$block->type === 'text'`. For errors, keep the nullsafe operator and supply a fallback, as in `$event->error?->message ?? 'unknown'`, so that there is always something to print.